**Claude Opus 5.6 and Claude Sonnet 5.6 Compared**

Anthropic introduced Claude Opus 5.6 and Claude Sonnet 5.6 together in a single changelog entry. The entry called them "smarter models for everyday coding and professional work" and said that they improved on their predecessors, Claude Opus 5.5 and Claude Sonnet 5.5, in coding and professional work. Although the two models were announced as a pair, Anthropic described them in terms of different kinds of jobs.

| | Claude Opus 5.6 | Claude Sonnet 5.6 |
|---|---|---|
| Improves on | Opus 5.5 | Sonnet 5.5 |
| Kind of work | Complex jobs lasting hours | High-volume everyday tasks |
| Anthropic's examples | Auditing a large codebase, tracing an outage to its root cause | Fixing bugs, drafting reports, filling in forms |

For Opus 5.6, the emphasis falls on duration and independence. Anthropic says the model can keep working for hours on a complex job while needing little steering, meaning little direction from a person along the way. Anthropic makes a second claim about Opus 5.6 that concerns visual material: the model is better at understanding charts, diagrams, and 3D designs.

Sonnet 5.6 is described in terms of volume. It is built for everyday coding and professional work, and the tasks that Anthropic lists for it are ones that come up in large numbers. One example is a coding task (fixing bugs), while the other two are office tasks (drafting reports and filling in forms).